**What Claude returns on Amazon Bedrock when it wants a tool**

Ask Claude on Amazon Bedrock for the current time while a clock tool is available, and if it chooses to use the tool, the assistant message contains more than plain text. One content part is written for people, for instance "I can help you find out the current time. Let me find that information for you". The other is meant for your code and specifies the tool and its arguments. The first is called the Text part, and the second is the `toolUse` part.